**Q: Where's the admin panel for Claude? I need the URL.**

There are two, one for each kind of organization.

If yours is a Claude Console organization, the kind used for building with the Claude API, manage it in the Claude Console at `platform.claude.com/settings/organization`.

If yours is a Claude Enterprise organization, the kind used for Claude apps such as claude.ai, go to Organization settings in claude.ai at `claude.ai/admin-settings`. That page is also the starting point when you set up a Claude Enterprise organization for the first time.

A quick way to remember it: Claude Console administration lives on platform.claude.com, and Claude Enterprise administration lives inside claude.ai.